The default workspace's ID is easy to miss on Claude Platform, depending on where you look for it. In the Claude Console, the Workspaces page (`platform.claude.com/settings/workspaces`) lists the default workspace too, and IDs like `wrkspc_01AbCdEfGhJkLmNpQrStUvWx` appear in the **ID** column. A script that asks the Admin API through List Workspaces gets the default workspace back only if the call includes the parameter `include_default=true`.